**When both copies of a memory move between syncs**

Between two syncs, an agent in a self-hosted sandbox may edit or delete a local memory file while the same memory is also changed in the store. Claude Managed Agents calls this situation a conflict, and it treats deletions as changes for that purpose. Resolution waits for a sync: for stores attached with `access: "read_write"`, your worker settles the matter the next time it syncs. Memory stores in self-hosted sandboxes are in beta.